**Briefing: what the initiating-coverage skill counts as good work**

*Subject.* The initiating-coverage skill belongs to the equity-research plugin in Anthropic's financial-services GitHub repository. Its use case is first-time comprehensive coverage of a company, and it states its target output quality as institutional, at the level of JPMorgan, Goldman and Morgan Stanley.

*Standards for outputs.* The skill names six, modeled on leading investment banks. Outputs should be comprehensive, meeting all minimum requirements, and detailed, giving specific data and examples in place of generic statements. They should be quantified, which means leading with numbers and metrics, and cited, with proper sources as clickable hyperlinks. Formatting should be professional and of institutional quality. Accuracy requires that all numbers be verified and cross-checked.

*Definition of success.* A successful workflow completes all 5 tasks in order, passes all input verifications, meets all quality standards and produces all required deliverables. Its numbers cross-check between outputs, and its final report is publication-ready.

*Controls on process.* Two rules govern how the work proceeds. First, Claude is instructed to verify inputs before starting any task, on the grounds that missing inputs lead to time wasted on incomplete work, low-quality outputs and rework. Second, the skill does not support an automatic run through all five tasks. A user has to request each task explicitly, and each has to be verified. The skill lists four benefits of this limit: quality control at every stage, the chance to review outputs before proceeding, the flexibility to pause and resume, and clear verification of prerequisites.